**Supervisor environment inheritance in Claude Code**

Claude Code's supervisor, the process that hosts background agents, exists as a single process shared by every terminal. Its environment comes from whichever shell starts it first. Suppose you export this in one shell only:

```bash
export HTTPS_PROXY=https://proxy.example.com:8080
```

Background agents receive the value if that shell happened to cold-start the supervisor. If a different shell started it, they don't, and nothing warns you. The same applies to CA path variables and mutual TLS (mTLS) variables exported in a shell.